The launch of Claude Opus 5.5 (`claude-opus-5-5`) on September 22, 2026 covered the Claude API, Claude in Amazon Bedrock, Claude Platform on AWS, Claude Models on Google Cloud (Google managed), and Claude in Microsoft Foundry. Fast mode, a research preview, became available for Claude Opus 5.5 on the same date. That fast mode announcement named one platform, the Claude API.